**Test users list: the entry a blocked tester needs**

**Test users** is a list of email addresses on an OAuth app that offers signing in with Claude, a Beta Service. It matters while **Who can link**, on the app's **Settings** tab in the Claude Console, reads **Test users only**. If a tester can't sign in under that setting, add the tester's email address to the list.